**I clicked Add for our Cloud KMS key in Claude Enterprise and nothing has happened yet. How long should I wait, and does it cover our old data?**

Allow up to 30 seconds, which is how long the check on a new customer-managed encryption key (CMEK) can take on Claude Enterprise. One of two messages ends the wait. **Encryption key configured.** means success, so click **Done**. **The encryption key couldn't be added.** means the check failed, so find the cause and retry. For Google Cloud KMS, confirm that the key has the label `anthropic-org-<ORGANIZATION_UUID>` set to `true`, with your organization ID in lowercase.

Coverage is forward-looking: the key protects data written from the time it's added. After success, let your users know which features changed.